The support assistant has a non-promptable version and a promptable version in Claude Platform's classification, which turns on what end customers (the product's users) can do. The non-promptable version takes its answers only from the developer's help content and declines everything else. In the promptable version, end customers can also have the assistant write code or an essay, which goes beyond answering from help content.